A market-research agent sometimes stops partway through its work with `stop_reason: "pause_turn"`. The developer's workaround was to send "please keep going" as a user turn.

The agent runs on a message thread, the Claude Messages API beta (header `message-threads-2026-08-12`) that stores the conversation server-side for a short time. A paused response should not get a new `user` message. It is resumed with a continue request from the paused response's `id` and an empty message list. The relevant fields are:

```json
{
  "thread": {"type": "continue", "previous_message_id": "<paused response id>"},
  "messages": []
}
```

As with every continue request, `system` and `tools` stay out. Threads are best-effort, so this request can return a 404. In that case, the agent replays the full conversation from its own copy in a new create request, and the replay includes the paused response.